**Quick check on two features: a drafting tool where users ask for a document and then steer the edits, and a text-to-video generator. Same classification?**

Yes, both are typical promptable offerings on Claude Platform. In an open-ended drafting tool, end customers request a document and then direct edits to any part of it, so they end up with text on any subject they steer it to. In a video generator, end customers describe any scene and receive a video of whatever they described. The formats differ, but in each case the customer decides the content, and classification depends on what end customers can do. If either of your features works differently from these typical versions, classify it by its actual behavior.